After each rollout, a hospital supplier's IT desk fields tickets from people who never clicked the button that links Claude to the inventory system. The desk wants that link to work without anyone having to click.

Claude Desktop v20.10192.0 (2026-12-29) added two ways for third-party (3P) deployments to sign users in to remote `managedMcpServers` connectors without a Connect press. `oauth.autoConnect` signed users in by their Windows sign-in. `oauth.enterpriseManaged` signed them in by the organization's identity provider, such as Okta. The administrator picks the one that matches how staff already log in and sets it on the connector's entry in `managedMcpServers`. The entry has to be complete: if it lacked a setting that these options needed, the connector wasn't loaded at all.